A contracting manager in healthcare watches her team negotiate agreements with providers one at a time. Before proposing any automation to her director, she wants a real example of AI doing this kind of negotiation at high volume.

Curative is such an example. The company is building a national provider network with agents on Claude. According to the Claude Resources page, Curative's deal-making agent negotiates more than 2,000 provider contracts a week. The case matches her question because the agent's job is the negotiation itself, and the figure is a weekly rate she can set beside her own team's pace. The story is titled "How Curative is building a national provider network with agents on Claude," and it is listed under both Startups and Healthcare & life sciences.